Getting from an initialized meeting to a stream of share frames takes a fixed sequence in the Zoom plugin's example for the Meeting SDK on Windows (partner-built, in Anthropic's knowledge-work-plugins repository). Raw recording starts, a renderer is created around the delegate that will receive frames, the sharing user's ID is looked up, and the renderer is subscribed to that user. An ID of 0 halts the sequence, and each `SDKError` result is checked against `SDKERR_SUCCESS`.

```cpp
err = createRenderer(&g_shareRenderer, g_shareDelegate);
if (err != SDKERR_SUCCESS) {
    std::cerr << "Failed to create renderer: " << err << std::endl;
    return;
}
```

All four steps, beginning with `StartRawRecording()`, live in `startShareCapture()`.